Firms and legal departments "will be better positioned for what comes next" if they adopt AI thoughtfully now, Anthropic contends. Its reasoning is that AI is no longer a curiosity and has become a practical tool, one able to help with the greater complexity of matters, with client expectations of faster turnaround, and with harder hiring. Anthropic makes this argument in its guide "Claude for the legal industry."